**`agent.thread_message_sent`**

`agent.thread_message_sent` is a Claude Managed Agents (beta) multiagent event recording an outgoing message between threads, the isolated event streams in which agents run. The sender is whichever thread's stream carries the event. Its payload includes `to_session_thread_id`, `to_agent_name` and `content`. On the primary stream, which is the session-level stream showing the coordinator's trace, the event means that the coordinator sent a task or a follow-up to an agent.